Some Claude Enterprise customers had been unable to use artifacts at all: those whose organization has Zero Data Retention, known as ZDR, for Claude Code. Anthropic lifted that restriction in a Claude changelog entry titled "Artifacts for organizations with Claude Code Zero Data Retention." Under that update, an Owner can enable artifacts for chat and for Claude Cowork on desktop.